**Keeping Linux devices on the builds you distribute**

A systems administrator is scripting the setup of fifty Linux desktops and also has a dozen already in use. Routine system patching must not move Claude Desktop on third-party (3P) off the version that his team ships.

The standard `claude-desktop` package adds Anthropic's apt repository, and the `disableAutoUpdates` key doesn't stop `apt`. The control is a line on the device. Before installing the package, he adds it to `/etc/default/claude-desktop`, creating the file if it doesn't exist:

```bash
echo 'CLAUDE_DESKTOP_ADD_REPO=false' | sudo tee -a /etc/default/claude-desktop
```

The dozen devices that already have the package need the same line plus a second step, which deletes two files from `/etc/apt/sources.list.d/` if they exist:

```bash
sudo rm -f /etc/apt/sources.list.d/claude-desktop.list \
           /etc/apt/sources.list.d/claude-desktop-updates.sources
```